**Worked example: testing an Electron signup flow with Claude Code computer use**

Priya, on a Max plan, has a local Electron app and an interactive Claude Code session open on macOS 14, the minimum version for computer use in the CLI. Pro and Ultra plans also have the feature. Team and Enterprise have it in public beta, with v2.1.336 or later and an Owner's activation. She types:

```text
test the onboarding flow
```

Computer use, which lets Claude open apps, click, type, and see the screen, is still off, and Claude Code asks **Turn on computer use?** Priya weighs the answers. **Not now** lets Claude Code ask again later. **Turn off** ends the question in all projects until she enables the feature in `/mcp`. She picks **Turn on**, which allows it in every project except any where she disabled it in `/mcp`.

Since this is Claude's first attempt to use her computer, a prompt requests Accessibility (for clicking, typing, and scrolling) and Screen Recording (for seeing the screen). She follows the links to System Settings, grants both, and selects **Try again**. macOS may require restarting Claude Code after Screen Recording is granted.

A separate terminal prompt covers her Electron app. It names the apps Claude wants to control, any extras such as clipboard access, and the number of other apps to be hidden if Claude takes full control of the screen. She chooses **Allow for this session** over **Deny**.

Claude opens the app, clicks through signup, and screenshots each step, with no Playwright config or test harness. The same ability lets Claude compile, launch, and click through a Swift app in the conversation where it wrote the code.